The output template for Task 1 (Company Research) of the initiating-coverage skill, part of the equity-research plugin in Anthropic's `anthropics/financial-services` GitHub repository, fixes how the research report begins and ends. It begins with a header block:

```
COMPANY RESEARCH REPORT: [Company Name]
Date: [Date]
Analyst: [Your name if applicable]
```

A table of contents follows that block. After the body of the report, the template closes with a part headed DATA SOURCES, which lists all sources with their dates and URLs. The analyst name is optional and is filled in only where it applies.